**Auto-connect** (`oauth.autoConnect`), the Windows-account sign-in for managed MCP servers in Claude Desktop 20.10192.0 or later, requires three things in the server's entry:

* **Client ID**
* **Tenant ID**, a single **Authorization server** entry, or **Authorization URL** and **Token URL**
* **Scope**

Claude Desktop doesn't load an entry that lacks any of them. The scope must include `openid` unless the sign-in flow is the OS identity broker. If the identity provider sends the user name or email address only with `profile` or `email`, that scope belongs in the field too.